**Review Checklist for Discovery Work Done with Claude**

Claude is strong at identifying patterns and organizing information across hundreds of discovery documents, the materials that parties exchange in litigation. Its role is to accelerate a lawyer's review, and the review itself remains the lawyer's job. This checklist covers one decision before upload and four checks afterward.

**Before uploading**

- Does the case involve truly confidential information, for instance trade secrets or highly sensitive personal data? If so, consider redacting the sensitive details first, or limit Claude's use to the non-sensitive portions of discovery.

**Before anything goes into a brief, filing or client communication**

- **Citations.** Compare every document number that Claude cites with your discovery index.
- **Dates.** Confirm that the dates in the analysis align with your case timeline.
- **Quotes.** Claude can extract direct quotes on request, such as a vendor's exact words about each missed milestone, grouped by milestone. This saves a manual search through large documents, but each quotation needs to be checked for accuracy.
- **Chronologies.** A timeline built by Claude calls for two further checks. Verify the temporal relationships between events, meaning which event preceded or followed which. Then confirm that no key events are missing. This second check differs from the others because it concerns what is absent from the timeline, so reading only the listed entries will not complete it.